**`actions` metadata in an agent response**

`actions` is the metadata field that the agent includes next to `content` in its response, according to the Actions Specification (v2) of the Claude Agent SDK email-agent demo. Including it is how the agent creates action instances, which are templates filled in with precise parameters, while a conversation is under way. The backend `Session` class handles the metadata, and the system automatically renders the instances as clickable buttons. A shortened example:

```typescript
{
  content: "I found that ACME Corp's invoice is 15 days overdue. Here's what you can do:",
  actions: [
    {
      templateId: "send_payment_reminder_acme",
      label: "Send payment reminder to ACME Corp for Invoice #2024-001"
      // other instance fields omitted
    }
  ]
}
```